**Q: I hand Claude a research question and a one-line prompt. What should I be adding?**

Claude's latest models can locate information across several sources and synthesize it effectively, and two additions to the prompt help you get the best of that.

Start with success criteria: spell out what a successful answer to the question looks like. Comparing three vendors, for instance, you might say the answer is complete once each vendor is assessed on the same points you listed.

Then ask for verification across multiple sources. A line such as "check each key claim against more than one source" does the job. For complex research there is a third step, a structured approach in which Claude develops competing hypotheses and tracks its confidence in notes.